An engineering director has to decide whether rewriting a large, old library in another programming language could fit inside a week or would swallow a quarter. He looks for a documented case with real numbers. Anthropic's customer story about Wiz, a cloud security platform, gives one. Wiz used Claude Code to migrate pypdf, a Python PDF library with over 20 years of development and more than 50,000 lines of code, into Go. The result was an 18,413-line Go codebase. The work took roughly 20 hours, split into 10 hours of active development and 10 hours of testing, so half of the time went to checking the port. Done manually, the same project had been estimated at 2–3 months of a highly specialized engineer's time. These figures describe Wiz's project as that story reports it.